A developer with a large stack of PDFs for Claude to analyze does not have to submit each one in a separate call. Many PDFs can be handed over for processing in a single request, which fits workloads where document volume is high. On Claude Platform, the tool for this job is the Message Batches API.